Twelve oversight topics are numbered 10.1.1 to 10.1.12 in the NIH/FDA clinical trial protocol template, beginning with the informed consent process and ending with the conflict of interest policy. Between them fall study discontinuation and closure, confidentiality and privacy, future use of stored specimens and data, key roles and governance, safety oversight, clinical monitoring, quality assurance and control, data handling and record keeping, protocol deviations, and publication and data sharing. They form Section 10.1, Regulatory, Ethical, and Study Oversight Considerations, which precedes Additional Considerations (10.2), Abbreviations (10.3) and Protocol Amendment History (10.4) in the copy bundled with Anthropic's clinical-trial-protocol skill.